**Starting a real estate review with five names**

Marcus covers property stocks and wants a view across real estate investment trusts (REITs). His first instinct is to type "Analyze all REITs" into Claude and wait. That prompt is too broad for Claude's financial analysis, since very large company sets can overwhelm the output or make the analysis fail.

A better opening names one subsector and lists the tickers:

```
Analyze these 5 industrial REITs first: PLD, DRE, FR, TRNO, STAG.
```

Marcus then reviews the initial results for those five companies. Only after that review does he move on to additional groups, giving Claude another short, named list each time and combining the results once the groups are done.